`Background tasks still running` begins a stderr line that Claude Code prints when a non-interactive `claude -p` run reaches the 10-minute cap on waiting for background work. Claude Code has stopped the work that the line names. Look for it when the run exits with code 0 but its answer lacks a background subagent's work. Raising `CLAUDE_CODE_PRINT_BG_WAIT_CEILING_MS` makes the run wait longer, here for 30 minutes:

```bash
CLAUDE_CODE_PRINT_BG_WAIT_CEILING_MS=1800000 claude -p "<prompt>"
```